One token goes in and a different token comes out: the workload presents the OIDC JWT from its identity provider and receives an Anthropic access token with a short lifetime. Claude Platform performs this trade at `POST /v1/oauth/token`, following the `jwt-bearer` grant that RFC 7523 defines. Developers on the Anthropic SDK are spared from constructing that call, as the SDK builds it from environment variables. The feature behind the trade is named Workload Identity Federation, abbreviated WIF.